Console Admin API keys serve two APIs. An organization admin creates one on the Admin keys page of the Claude Console, and it works with the Admin API. In the Compliance API, its reach stops at the Activity Feed and Safety Cases. Safety Cases adds a condition on when the key is made: create it while the Safety Cases API is available.